# Questions about tailoring the Claude for Small Business plugin

**What changes when I customize the plugin?**
Its skills, the instruction sets that Claude follows for each workflow, begin to reflect your business. The weekly `/monday-brief` opens with what matters most to you. The month-end `/close-month` skill applies your category conventions and the flags you care about. The cash-forecasting `/plan-payroll` skill knows your team and the way each customer pays.

**How do I correct a skill so that the fix lasts?**
There are three moves. State the correction, for instance by telling `/invoice-chase` that you chase at 15 days or telling `/monday-brief` what to lead with. Ask Claude to add that change to the plugin. When Claude displays the updated version, save the plugin again. The change takes effect on the next run.

**What happens when I explain a flagged transaction?**
During `/close-month`, Claude flags uncategorized transactions, likely duplicates and expenses with no receipt. You say what each one is, as in "the Coastline charge is packaging, cost of goods," and Claude updates the reconciliation spreadsheet. To have a correction used in later runs, follow the steps above: ask Claude to add it to the plugin and save the plugin again.

**Which policy covers how Anthropic uses my data?**
That depends on your Claude plan. One policy applies to individual plans and a separate one applies to Team and Enterprise plans. Read the one for the plan you are using.